Near the end of a long translation-review batch, Hana wants her agent to report on every document, including the first ones. If the conversation is condensed twice, she asks, can the earliest work survive both rounds?

It did in the Claude Cookbook tutorial of November 24, 2025. That tutorial used SDK-based compaction, where `compaction_control` on `client.beta.messages.tool_runner` in the Anthropic Python SDK (0.74.1 or later) replaces the history with a summary whenever usage passes `context_token_threshold`.

The summaries in that run were cumulative. The first listed the task overview along with TICKET-1 and TICKET-2 as completed. The second repeated the overview and both records, added TICKET-3 and TICKET-4 as completed, and showed TICKET-5 in progress. Hana can set `"enabled": True`, choose a threshold and read her second summary to confirm that the early documents appear. The SDK method fits older models or cheaper summarizers, while Opus 4.6 users are pointed to server-side compaction.